Hive records from a beekeeping cooperative go to an agent that writes and runs scripts to chart honey yields. Everything lives on one cloud machine running self-hosted Claude Managed Agents with Docker Compose. To save setup time, the developer plans to grant that machine's built-in cloud identity access to the bucket where uploads are kept.

That shortcut exposes the whole bucket. On Docker Compose, code in a session could take the host's cloud role and use it to reach every file. A bucket that serves as the store for the Files API (in preview on self-hosted servers) therefore needs its own credential, and the operator passes that credential to the server instead of using the host's role.

Only this deployment should have access to the store. The server doesn't encrypt file contents and a database backup doesn't include them, so the cooperative backs up and encrypts the bucket itself.